**The `messages.{i}.content.{j}` prefix on the `fallback` tag error**

`messages.{i}.content.{j}` is the location prefix on this Claude API error, a 400 `invalid_request_error`:

```text
messages.{i}.content.{j}: Input tag 'fallback' found using 'type' does not match any of the expected tags: {tags}
```

The prefix points at the `fallback` block in the message history, content that comes from server-side fallback, the beta that retries refused requests on another model. The request lacked that beta. Resend it with `server-side-fallback-2026-07-01`, and keep the beta on all other requests of the conversation too.